**Avoiding an undercount of a run's tokens**

Reading only the first page of a session's thread list can leave out threads, and their tokens with them. In Claude Managed Agents (beta), the tokens of a workflow run (one execution of an agent-written program) are the sum of the `usage` counts on its threads, skipping threads that have none. Fetch every page by passing `next_page` as `page` until no value comes back: `None` in Python and Rust, `nil` in Ruby, `Optional.empty()` in Java, `""` in Go. The field that ties a thread to its run is `workflow_run_id` (`workflowRunId` in Java, `workflowRunID` in PHP, `WorkflowRunID` in C# and Go).